The Model Context Protocol (MCP) Events extension, in the revision defined by SEP-3415 (created 2026-10-05), has no protocol-level flow control. It includes neither credit-based nor token-based backpressure. The reasoning is that LLM inference is the dominant bottleneck in an MCP event pipeline: processing a single event may take seconds to minutes of model time. Next to that, delivery rates from typical upstream sources are negligible, so the system is bound by the consumer and not by the producer.